**Worked example: from "get quotes on this" to a recorded decision**

Suppose a buyer at a plant using Anthropic's Claude for Manufacturing plugin uploads a drawing, pastes in quantities and writes "get quotes on this." That phrase is one of those the `supplier-quote-request` skill is meant to answer, along with others such as "source this part" and "who else can make this?"

The skill has Claude locate the plant setup before anything else. Staying in the task's own folder, and never using `cd` to enter the plugin, Claude is to run:

```
python3 -I <this skill's folder>/../../shared/scripts/plant_setup.py find
```

It then does the `setup_page_first` step and reads the profile at `profile_path`, plus any rate at `rates_path`.

Imagine the checks clear but an item the request for quote needs cannot be found. The skill's instruction is to list that item as missing and name where it should have come from. Its stated reason is that package quality determines bid quality: a vague request brings defensive pricing, incomparable responses and a second round of questions costing two weeks.

Later, after releasing the package and sending the emails, the buyer pastes in the replies and writes "compare these bids." Each bid is read into the same supplier-bid shape. If one supplier left fields blank, every one of them is listed. The comparison is computed in code for each quantity break, with source references, and a recommendation follows with its reasons.

When the buyer finally says "we're going with this supplier," the decision is the buyer's own. The skill's remaining job is to record who decided and when.